Caylent's model selection for Caylent Accelerate, its agentic delivery system, began with one constraint. Accelerate runs inside customers' own AWS environments through Amazon Bedrock, so models unavailable on Bedrock were excluded from the start. Caylent then tested frontier and fine-tuned open-source models on security, enterprise suitability and task performance. In those tests, Claude stood out on instruction-following, code generation across database dialects, and reasoning over the long contexts that migrations produce. The team said: "In production, inconsistent outputs are expensive, and Claude's reliability was the deciding factor."